An account representative notices that the plant's working notes on a bracket include a cheaper way to make it. She thinks the buyer would appreciate seeing the idea, along with the 3D model, and starts drafting an email.

Under the claude-for-manufacturing plugin's geometry estimate contract, none of that is sent. The geometry estimate, the plugin's description of a part as the plant would make it, is an internal estimating aid and never goes to a customer. The model it describes was generated by the plant to estimate from. It is not the customer's design and it is not a proposal.

The rule covers the `cost_down_proposals` field too. A cheaper way to make the part is an idea for the estimator, not a change offered to the customer. The representative leaves the model and the cost-down idea out of her email.